A junior analyst is an ordinary member of her company's Claude Team plan. Fin, Anthropic's AI support agent, could not resolve her problem, and she keeps looking for a button that connects her to a person. Her seat type has no direct access to human specialist support. The same holds for members of a Claude Console organization who are not Admins. These users get their answers from Fin. When Fin finds no resolution and the issue has to reach Anthropic's human team, someone with a higher role must make contact on the member's behalf: the account's Primary Owner, an Owner, or a Console Admin. The analyst's next step is to pass the details to her plan's Owner and ask them to escalate.